# Worked example: fast mode for a channel's own session in Claude Tag

Priya's team uses Claude Tag, Claude in Slack, in a channel that has its own session, the one Claude works from outside any thread. The footer on Claude's replies names the model in use, and it currently shows a Sonnet model. She wants quicker top-level replies and accepts fast mode's higher cost per token.

**Step 1.** At the channel's top level she sends:

```text
@Claude !fast
```

Fast mode runs on Opus models, so Claude moves the session from Sonnet to the newest Opus model she can use. Had the session been on Opus already, it would have stayed put. Either way, replies speed up only if that Opus version supports fast mode.

**Step 2.** Claude's confirmation appears as a reply under her command, visible to everyone in the conversation. Because the model changed, it names the new one. In a thread, such a confirmation looks like this:

```text
Fast mode is on for this thread. Switched to claude-opus-5-5, since the previous model has no fast mode.
```

Priya's version says "channel" where this one says "thread". The sessions belonging to individual threads run at the same speed as before.

**Step 3.** Later she wants standard speed. She posts `@Claude !fast off` as a new top-level message, since the reply thread under the confirmation is the wrong place for it.

**Step 4.** The footer still shows the Opus model, because `!fast off` doesn't undo the switch. To return to Sonnet, Priya asks Claude to switch models.